# Choosing how to keep Claude Desktop SSH sessions off a host's AWS profile

When Claude Desktop uses Amazon Bedrock with a named AWS profile, the Claude Code engine in an SSH remote session signs in with the profile of that name on the host. This needs Claude Desktop 7.37095.0 or later and a Linux or macOS host. No configuration key controls the behavior on its own: it applies to every Linux or macOS host that `sshHostAllowlist` allows. Check existing hosts before you update Claude Desktop, because a profile with the configured name that is already there is used as it is.

Pick an option by scope.

**One host should be excluded.** Keep its name off `sshHostAllowlist`, and make sure that no wildcard in the list covers it. New SSH sessions and connections under that name are then refused.

**The host names a launcher.** A launcher is a program that starts Claude Code. Turn on `claudeCodeProcessWrapperEnabled` so that the launcher does the starting. With the key off or unset, or with no launcher found on the host, a new session still signs in with the host's profile.

**The whole deployment should be excluded.** Set `inferenceBedrockAwsDir` to a folder outside the user's home directory, and move the device's AWS files into it. SSH sessions are then refused unless a launcher on the host starts Claude Code. Skip this option for a single sign-on profile, which must stay in `~/.aws`.

Whichever option you choose, deliver the keys where users can't change them. All three act on new sessions, so don't count on them to end an engine that is already running. For that, stop the engine's processes on the host and revoke its credentials in AWS.